A listening or speaking standard calls for responses that are spoken, pointed, sorted, drawn or circled, whereas a decoding, spelling or writing standard calls for paper, with real words read and written on a student page. The form of the task follows from what the standard names. Once a lesson states its scope, all later tasks are bound by that statement. These requirements belong to the output contract of the `k12-lesson-plan-creation` skill in anthropics/k12-teacher-skills.